Priya builds the Android app for a regional credit union and wants members to reach a support agent from inside the app. She is unsure where the setup code belongs: in each screen that offers help, or somewhere that runs earlier.

The Android SDK lifecycle guide for Zoom Contact Center, part of the partner-built Zoom plugin in Anthropic's knowledge-work-plugins GitHub repository, places this at startup. The app initializes the SDK once, in `Application.onCreate`. It does not repeat that step per screen.

The guide lists one optional startup step. Before a channel such as chat or video is launched, the app can set or update the context user name. Priya can skip it, or she can supply the member's name before the channel launch. Getting a service and building its item come afterward, in the channel initialization stage.